To opt out of a Claude Code plugin that a repository turns on through its project settings, you need a `false` in a file that outranks the project's `.claude/settings.json`. Putting it in `~/.claude/settings.json` fails: user settings rank below project settings, so the project's `true` wins. The file that ranks above the project file is `.claude/settings.local.json`. Set the plugin id to `false` in that file and the opt-out applies on your machine.